Well-formed output can hide a reasoning shortcut. Ask Claude Sonnet 5.5 to rank a list of vendor quotes and return JSON, and it will often go straight to the answer with no thinking, most commonly when effort is `low` or `medium`. That matters when the reply has no room for prose working, because the model then has nowhere else to work the ranking out and may be less accurate. The Claude API feature that restricts the reply this way, to schema-matching JSON alone, is structured outputs.